**How do I put a static background or border image onto the canvas in a Zoom Layers app?**

Use `drawImage()`. The Layers API is the part of the Zoom Apps SDK for building immersive video layouts and camera overlays, and the Layers API reference in the partner-built Zoom plugin (in Anthropic's knowledge-work-plugins repository) gives this signature:

```typescript
drawImage(options: DrawImageOptions): Promise<DrawImageResponse>
```

The method draws static images such as backgrounds, overlays and borders. Its only required option is `imageData`. The position options `x` and `y` are `PixelValue`s (an `"Npx"` string, an `"N%"` string or a raw number) and each defaults to `"0px"`. Stacking order comes from `zIndex`, a number that defaults to `1`.